Bubble, a visual app builder offered as a plugin in the Claude marketplace, says in its listing that more than 6 million builders use it. The same listing names four kinds of software that founders and teams build on Bubble: SaaS products, marketplaces, client portals and internal tools. Both the user count and the list of uses are Bubble's own claims.